**Q: Switching Claude Code managed settings to `rbac_groups` returned 400. We have no group settings or default, and our org settings are over 1 MiB. Did anything change, and how do I get past this?**

Nothing changed. With no RBAC (role-based access control) Group settings and no default settings, a switch to `rbac_groups` mode has to copy the organization settings into a new default. If that copy can't be made, `POST /v1/organizations/claude_code/managed_settings/configuration` returns `400` and leaves everything as it was.

When the organization settings can't be read, are over 1 MiB, or aren't valid, the way around is to set the default settings first. With a default in place, the switch no longer needs the copy. The Claude Code Managed Settings API is a beta for Claude Enterprise organizations only, and each request needs `anthropic-beta: ce-claude-code-managed-settings-2026-10-06`.